**Q: Claude called my tool through the beta endpoint. How do I read the arguments in C#? Is the input a JSON string I need to parse?**

It is already a dictionary. In the Anthropic C# SDK, `BetaToolUseBlock.Input` has the type `IReadOnlyDictionary<string, JsonElement>`. Narrow the response block with `TryPickToolUse`, index `Input` by the argument name, and call the `JsonElement` extractor that matches the value's type:

```csharp
if (block.TryPickToolUse(out BetaToolUseBlock? tu))
{
    int a = tu.Input["a"].GetInt32();
    string s = tu.Input["name"].GetString()!;
}
```

In this code, `block` is a `BetaContentBlock` from `BetaMessage.Content`, returned by `client.Beta.Messages.Create`. The keys `"a"` and `"name"` are examples, so substitute your tool's argument names.